Norges Bank Investment Management (NBIM) is described by Anthropic as pioneering the use of agentic AI to transform its operations. The description appears on Anthropic's page for an on-demand webinar in which NBIM, which manages the world's largest sovereign wealth fund, recounts its experience of deploying AI. Stian Kirkeberg, Head of ML and AI at NBIM, is among the featured speakers, alongside representatives of Anthropic and AWS.